Lucia writes workflow instructions for a logistics firm's agents and wants to tag them with an owner. An official-looking prefix seems sensible to her, so she drafts a key beginning with `io.modelcontextprotocol/`.

Her instructions are skills, directories with a `SKILL.md`, served by a Model Context Protocol (MCP) server under the MCP Skills Extension (SEP-2640, a Final-status proposal created 2026-04-23). Inside the frontmatter `metadata` object, keys with that prefix are reserved for metadata defined by MCP extensions. The Skills Extension as accepted defines no such keys. Lucia's owner tag is not extension-defined metadata, so it needs an unprefixed key, like the `version` key here:

```json
"metadata": { "version": "2.1.0" }
```

The rule has a second half for software that reads skills: implementations SHOULD ignore keys under `io.modelcontextprotocol/` that they do not recognize.